An attacker can file a ticket in a launch tracker, and any PM can write whatever they like in a ticket's title, description or comments. An agent that reads those tickets therefore handles untrusted input, and its triage can route on what a ticket says without vouching for it. Three-tier isolation is the design answer used by Anthropic's Launch Radar template in anthropics/claude-for-legal, which separates the work among `tracker-reader`, a middle tier made up of `risk-classifier` and the orchestrator, and `memo-writer`.